`_additionalProperties()`, called on a nested built object such as a `Metadata` instance in the Anthropic Java SDK, gives access to the undocumented properties that were added to it. They get there through `putAdditionalProperty()` on the nested class's own builder. Like every `putAdditional` method, it should see trusted input data only.

```java
import com.anthropic.core.JsonValue;
import com.anthropic.models.messages.Metadata;

Metadata metadata = Metadata.builder()
    .putAdditionalProperty("secretProperty", JsonValue.from("42"))
    .build();

metadata._additionalProperties();
```

The resulting object is attached to a Claude API Messages request with the `metadata(...)` method of the `MessageCreateParams` builder.